A logistics-software vendor's nightly job tears down test plugins that its build system published. It picks them by name, and a product manager has since uploaded her own revision to one of them.

The inventory in the Claude Enterprise Plugins API includes what members and administrators create in claude.ai, and a delete permanently removes versions that other people added. Before treating a plugin as its own, the job should check the plugin's `created_by`. It must be an `api_actor` whose `api_key_id` belongs to one of the pipeline's keys:

```json
{ "type": "api_actor", "api_key_id": "apikey_01Nq9vN6rT2zH7uW4bX5mR8s" }
```

The same test applies to each version's `created_by`, across every page of `GET /v1/organizations/plugins/{plugin_id}/versions`. If the plugin or any version shows another value, including `null`, the job must not delete the plugin automatically.